**Reading a lever's expected effect**

The expected effect of a Claude API latency lever, meaning a change made to speed up a workload, is a statement of direction. It says which way a wait should move and leaves the amount open. The amount varies with five things: the model, the workload, traffic load, time of day and the network. "A cache read lowers time to first token" is an expectation of this type, and it carries no figure in seconds.